**Q: On Windows, srt's network filters catch every outbound path from a sandboxed process, don't they?**

Not every path. Anthropic Sandbox Runtime (`srt`) uses a machine-wide Windows Filtering Platform (WFP) filter set that blocks outbound connections made by processes running as the `srt-sandbox` account, except loopback to the proxy port range. The proxies listen inside that range, which creates a controlled channel for network access. The README names two gaps. The filters do not follow a sandboxed process that puts a different token on a thread before creating a socket, and they do not follow traffic that a system service carries on the process's behalf.